Reviewing a fix instead of writing it becomes the developer's job when a Claude agent plans the solution, makes the code change and opens the pull request. In Sentry's setup that agent runs on Claude Managed Agents, and it starts from a diagnosis passed to it. The diagnosis is a root cause analysis, built on detection of an issue by querying source code along with telemetry such as errors, logs, spans and metrics. Producing it and handing it off is the role of Seer, Sentry's AI debugging agent.